`claude-code-sessions/` holds the Code session records of Claude Desktop on third-party (3P), inside the application-data directory. A record has the session's working folder, its settings, its title, and sometimes a short summary. The folder does not contain the conversation transcripts. Those are in Claude Code's own store at `~/.claude/projects/`, which is outside the application-data directory.